**How do I stop my practice opponent from being a pushover?**

Say so directly in the prompt when you ask Claude for the debate practice artifact, the interactive tool it builds for you. Ask for the strongest possible opponent and a tough challenge, and rule out strawman arguments, meaning weak versions of the other side that are easy to knock down. This wording does the job:

```
Can you create an artifact where I can practice debating any topic against the strongest possible opponent? Make it genuinely tough - I need practice against the best case for the other side, not weak strawman arguments.
```

You can also state that you want to be challenged with real counterarguments and evidence.